**Q: What triggers `account workload drained` on a Claude Code self-hosted runner, and is a restart always enough?**

Not always. The full line, `[runner:exit] account workload drained — exiting`, appears when the runner (the process executing cloud sessions on your infrastructure) is no longer running any session. Two example situations call for different responses. If you archived or deleted the session, nothing needs repair, and you simply start the runner again. If the session failed to start, resolve the cause first and then start the runner. A git error that includes `could not read Username for` and your git host's URL is one such cause: the runner had no HTTPS credentials for that host. Self-hosted environments are in public beta on Team and Enterprise plans.